Checking an organization's effective spend limits from Go means requesting GET `/v1/organizations/spend_limits/effective`. The Anthropic Go SDK hands the answer back as `anthropic.SpendSummary` items in a `*pagination.PageCursor` page. The call needs a context and an `anthropic.OrganizationSpendLimitEffectiveListParams` value, and it lives on the `Effective` resource under `SpendLimits`, as `client.Organization.SpendLimits.Effective.List`.

```go
// client is the SDK client, ctx is a context.Context
var query anthropic.OrganizationSpendLimitEffectiveListParams
page, err := client.Organization.SpendLimits.Effective.List(ctx, query)
// page is a *pagination.PageCursor[anthropic.SpendSummary]
```